ABC Legal, a U.S.-based legal document delivery company, gave Claude Enterprise to its 1,100 employees earlier in 2026, according to an Anthropic customer story dated August 17, 2026. CTO Brandon Fuller led the rollout. Teams in service of process, eFiling, appearance counsel operations, marketing, compliance, finance and other areas then started building automations on their own initiative. Fuller credited the ease of use of connectors and tools: "Our users really flocked to it," he recalled.